**Dedicated virtual machines for Claude Code**

A dedicated virtual machine gives the strongest separation of all the environments for running Claude Code. It has its own kernel, and in cloud or microVM deployments it also has its own virtualized hardware. You can use a cloud instance, a local hypervisor, or a microVM such as Firecracker. The full operating system is isolated, Docker is not required, and the setup effort is high.